Handling for a refused Claude API request is documented value by value rather than only in general terms. To respond to a given refusal, an application developer can look up what scope it falls under, which models produce that kind, and what handling applies. The value that ties these together on Claude Platform is the refusal category, described in the Refusal categories reference.